**Can I create, edit and delete RBAC groups from code, and is the edit a PUT or a PATCH?**

You can do all three, and the edit is a POST. The Anthropic Python SDK handles RBAC (role-based access control) groups through five methods on `client.organization.rbac_groups`:

- `create(**params)`: POST /v1/organizations/rbac_groups, returns `RBACGroup`
- `list(**params)`: GET /v1/organizations/rbac_groups, returns `SyncPageCursor[RBACGroup]`
- `retrieve(rbac_group_id)`: GET /v1/organizations/rbac_groups/{rbac_group_id}, returns `RBACGroup`
- `update(rbac_group_id, **params)`: POST /v1/organizations/rbac_groups/{rbac_group_id}, returns `RBACGroup`
- `delete(rbac_group_id)`: DELETE /v1/organizations/rbac_groups/{rbac_group_id}, returns `DeletedRBACGroup`

Deleting a group yields a `DeletedRBACGroup` and not the group object, and listing yields a cursor-paginated result.